`client.beta.sessions` is the namespace for Claude Managed Agents sessions in three Anthropic SDKs, namely Python, TypeScript and Ruby. It sits beside `client.beta.agents`, which those same SDKs use for agents. Both hang off `client.beta`, and Managed Agents support in the SDKs is beta.

```
client.beta.sessions
client.beta.agents
```